`mcp_servers` is one of two places where an MCP server gets renamed after Claude Opus 5.6 rejects its name in an MCP connector request; `tools` is the other. For new conversations, those two edits complete the fix. The SDK spellings differ by language: Java and PHP write `mcpServers`, C# writes `McpServers`, and Go writes `MCPServers`, while C# and Go both use `Tools`. A conversation that is already running needs a further rename in its `mcp_tool_use` blocks.